The Deel plugin, listed in the Claude marketplace, connects Claude to a user's Deel account and includes these payment and adjustment tools:

- `add_off_cycle_payment_for_contract`
- `create_invoice_adjustment`
- `get_adjustments`
- `get_advance_eligibility_check`

Going by the names, the first two add or create something (an off-cycle payment for a contract, an invoice adjustment), and the last two retrieve something (adjustments, an advance eligibility check). Deel's listing counts tracking payments among the plugin's natural-language tasks.